**`allowed_callers` and direct calls**

`allowed_callers`, a field in a custom tool's definition on the Claude Messages API, matters for async tools, the feature that lets an application answer a slow call with `status: "running"` and send the outcome afterward. Only a call that Claude makes directly can be async. A call that Claude's code makes through programmatic tool calling cannot. To have Claude call a slow tool directly, put this in the tool's definition:

```json
"allowed_callers": ["direct"]
```

Omitting the field from the definition has the same effect: Claude calls the tool directly.